**Some user turns hurt my cache and others don't. What's the pattern?**

*We use Claude with thinking enabled and prompt caching on the Messages API. I can't predict which new user messages keep the cache alive.*

Two things decide it: what the message contains and which model you call. A user message made up only of tool results leaves the cache valid. Anything else, such as typed text, keeps the cache valid only on models that preserve earlier thinking blocks by default: Claude Opus 4.5 and later Opus models, Claude Sonnet 4.6 and later Sonnet models, Claude Haiku 5.5, and every Claude Fable and Claude Mythos model. On other models, non-tool-result user content strips all previous thinking blocks from context and invalidates the cache.